**Q: I've written plenty of filter configs. In a hookify rule with several conditions, I take it any one match fires the rule?**

No, all conditions must match for the rule to trigger. An advanced rule in Anthropic's hookify plugin uses a `conditions` list, and each entry has a `field`, an `operator` and a `pattern`:

```markdown
---
name: warn-sensitive-files
enabled: true
event: file
action: warn
conditions:
  - field: file_path
    operator: regex_match
    pattern: \.env$|credentials|secrets
  - field: new_text
    operator: contains
    pattern: KEY
---

🔐 **Sensitive file edit detected!**

Ensure credentials are not hardcoded and file is in .gitignore.
```

This rule warns only when the file path matches `\.env$|credentials|secrets` and the new text also contains `KEY`. An edit that satisfies just one of the two conditions does not trigger it.